A quality question about a Qase project may call for an analysis of coverage gaps, failure triage, flakiness or release readiness. In the Quality Supervisor plugin from the Claude marketplace, an autonomous QA supervisor sends each question to the fitting analysis and returns evidence-backed reports; its name is `quality-supervisor`. A separate component that runs before a tool call is listed as `PreToolUse`.